AWS Marketplace is one of the places to get the Claude Enterprise plan. It sits alongside two other routes: the self-serve purchase made online at claude.ai/create/enterprise, and the sales-assisted purchase made through Anthropic's Sales team. Enterprise is the plan designed for organizations that need advanced security, compliance controls, and scalable AI across their teams, and it includes everything in the Team plan.